**Q: My C# code treats every item in an `mcp_tool_result` as text, since MCP tool results are text only. Is that still a safe assumption with the Anthropic C# SDK?**

Not since version 13.23.0. That release of the Anthropic C# SDK (2026-12-18) added images in MCP (Model Context Protocol) tool results. In the beta types, the items of `mcp_tool_result` content became either text blocks or image blocks, so code that assumes text needs to check each item's type before using it.

There is a header change to make as well: send the `mcp-client-2026-11-21` beta header in place of earlier MCP beta headers. When you upgrade, swap the header and review every loop that reads the content items of an `mcp_tool_result`.